**Q: I already have an Admin API key, so I figured I could create telemetry destinations through the Anthropic Terraform provider with it. Yes?**

No. In the Anthropic Terraform provider, an Admin API key can read telemetry destinations, but it can't create, change, or delete them. To manage them you need a profile, meaning an `ant` CLI profile, with the `org:admin` scope.

Service accounts and federation have the same requirement: the credential listed for them is a profile with the `org:admin` scope. This differs from workspaces, workspace members, external keys, and external storage, where either an `org:admin` profile or an Admin API key is accepted.